**Q: I'm handing a few custom slash commands to my team. I was thinking of putting usage notes in an HTML comment under the frontmatter. Is that how people do it?**

Yes, that matches the example in the command-development skill of Anthropic's plugin-dev plugin for Claude Code. The comment sits below the YAML frontmatter and carries Usage, Requires and Example lines:

```markdown
---
description: Deploy application to environment
argument-hint: [environment] [version]
---

<!--
Usage: /deploy [staging|production] [version]
Requires: AWS credentials configured
Example: /deploy staging v1.2.3
-->

Deploy application to $1 environment using version $2...
```

The skill lists four documentation habits: add comments that explain complex logic, show usage examples in comments, list requirements so dependencies are documented, and version commands by noting breaking changes.